**People keep mentioning the "tool runner" for Claude. What is it, and which part of my code does it take over?**

The tool runner is an abstraction in the Claude SDKs, under the beta messages namespace (`client.beta.messages.tool_runner()` in Python). It stands in for the agentic loop, the cycle that developers otherwise write themselves: send a request to the API, look at `stop_reason`, execute the tools that Claude asked for, add the results to the conversation, and go around again. Three chores move inside the SDK as well. It wraps tool errors, it formats tool results, and it manages the conversation. Your part is to define the tools as functions and read the final message.